The Claude Academy course AI Fluency for Students looks ahead: its goal is to prepare students for a future where AI fluency is essential. In the course, AI Fluency means using AI effectively, efficiently, ethically, and safely. This forward-looking goal is listed among the key takeaways of the first lesson, "Welcome to AI Fluency for students".